# Questions about a 404 from Security posture results

These answers concern `GET /v1/compliance/organizations/{organization_id}/security_posture` in the Compliance API, which evaluates an organization's security controls.

**Does `not_found_error` mean there was nothing failing to report?**
No. A 404 gives no information about whether the organization has failed controls.

**Can the error body tell me why it happened?**
It cannot. One body serves every 404 cause, and a request to a path that does not exist gets it too. Check the URL, then work through the causes.

**Could the ID be wrong?**
A 404 follows when `organization_id` is not a UUID, matches no organization, or refers to a deleted one. A real ID can also be out of reach: the parent organization itself, an organization under a different parent, and an organization that a single-organization key does not cover all return 404.

**The ID is right. What else is there?**
The organization may not be on Claude Enterprise, or Security posture may be unavailable to it, which is the case for a Claude Console organization. Its Security posture page may have been turned off. The feature may also be available while the endpoint does not serve that organization. Finally, availability may have been impossible to check, and in that case a later request can succeed.

**Should I retry?**
Not at once. The errors with retry instructions are different ones. A 504 `timeout_error`, or a 503 lacking an `error_code`, is temporary and gets exponential backoff. A 503 `overloaded_error` carrying `posture_evaluation_failed` in `error.details.error_code` says that no result could be produced; retry after the `retry-after` wait, and contact Anthropic support one time if later runs show it again for the same organization.